TikTok for Business, the Claude marketplace plugin for TikTok advertising campaigns, lists two audience tools, `dmp_custom_audience_list_get` and `dmp_saved_audience_list_get`. Its creative tools include `creative_portfolio_list_get`, `file_image_ad_search` and `file_music_get`. For ad creation the listing names `smart_plus_ad_create`, the only one of the plugin's 24 listed tools whose name ends in `_create`.